The `cold-start-interview` skill in the litigation-legal plugin (Anthropic's anthropics/claude-for-legal repository) exists to capture a lawyer's practice frame a single time. That frame is stored in the practice profile file, CLAUDE.md, and the plugin's other work depends on it: each matter intake, chronology build, brief draft and status rollup reads from the file. According to the skill's own statement of purpose, a missing frame leads to weaker triage calls from the plugin and forces the user to think from scratch on every occasion.